Dana is in-house counsel at a logistics company. A vendor has sent a long master services agreement (MSA), and her usual routine is to keep the company's negotiating standards open on one screen and the draft on the other, marking problem clauses by hand for an afternoon.

Claude Academy's contract redlining use case covers this job. It is a Legal workflow, listed at 15 minutes, that runs in Claude Cowork. Claude goes through the incoming contract clause by clause and compares each one with the team's contract playbook, the document that sets out the team's standard positions. Every clause gets a rating of green, yellow or red, and Claude drafts redlines (proposed edits) that Dana can send back to the counterparty. She ends up with a clause table and a redlined draft to review.